An impatient manager double-clicks "Save" in a catering company's admin tool, and the form submits an employee's new Claude cap twice. The developer worries that the employee now has two competing caps, and starts writing deduplication code.

No duplicates arise with the Claude Enterprise Spend Limits API. `POST /v1/organizations/spend_limits` is an upsert keyed on `(scope, period)`, where the scope identifies the user and the period is the recurring window, for which only `monthly` is supported. Setting a limit for a user and period that already has one overwrites it in place. In the Python SDK:

```python
client = anthropic.Anthropic()
scope = {"type": "user", "user_id": "user_01AbCdEfGh"}

client.beta.organization.spend_limits.set(scope=scope, amount="50000")
client.beta.organization.spend_limits.set(scope=scope, amount="75000")
```

One override remains, at `"75000"` ($750.00 for USD). The call requires an Enterprise Admin API key with `write:spend_limits`, and it is limited to Claude Enterprise organizations.